A vegetable-garden planner should print Claude's reasoning in gray and the planting schedule in bold, but the developer's `response.content[0].text` will not even compile. In the Claude API TypeScript SDK, `response.content` is an array of blocks of different kinds, and each must be narrowed by `.type` first. A block of type `"thinking"` holds its text in `block.thinking`; a block of type `"text"` holds it in `block.text`. A complete adaptive thinking request on Claude Opus 5.6:

```typescript
const response = await client.messages.create({
  model: "claude-opus-5-6",
  max_tokens: 16000,
  thinking: { type: "adaptive", display: "summarized" },
  output_config: { effort: "high" },
  messages: [{ role: "user", content: "Plan four raised beds for spring." }],
});

for (const block of response.content) {
  if (block.type === "thinking") {
    console.log("Thinking:", block.thinking);
  } else if (block.type === "text") {
    console.log("Response:", block.text);
  }
}
```

Without `display: "summarized"`, the thinking text on Claude Opus 5.6 comes back empty.